`deny` is the reply that an application should give when a Claude Managed Agents tool call has paused for approval and no person is watching the run. Such pauses can occur under the `auto` permission policy, set on a toolset as `"permission_policy": {"type": "auto"}`, and the application's event loop is what answers them. The opposite shortcut, sending `allow` to every paused call, should never be used.